Ending voice sharing with Anthropic and clearing out past audio are two separate actions in Claude for iOS and Android on Free, Pro, Max, and Ultra plans. A person who only switches off "Allow us to use your voice data" prevents future sharing, but earlier voice mode and dictation recordings aren't deleted by that switch. To remove those earlier recordings, the person taps "Delete shared recordings."